An aquarium-supply store calls Claude through Amazon Bedrock (bedrock-runtime). Its web server makes the first request under one cloud identity, while a background worker with a different identity handles second attempts after refusals. The developer plans to pass the refusal's token between them through a queue.

That design needs a change. The token belongs to fallback credit, a Messages API beta that lowers the price of retrying a refused request on another model. On three platforms, the token is bound to your caller identity, because they have no workspaces: Amazon Bedrock, Amazon Bedrock (bedrock-runtime), and Claude Models on Google Cloud (Google managed).

Have the retry that carries `fallback_credit_token` go out under the same caller identity that received the refusal. Send the `fallback-credit-2026-07-01` beta on both requests, and make the retry within 5 minutes, which also limits how long it can sit in a queue.